Tomás maintains a script that downloads reports through presigned AWS URLs. Inside the Claude Code sandbox, where his AWS keys are masked (replaced with placeholder values), the sandbox proxy fails those requests, and he would rather see what AWS itself answers.

The proxy can't re-sign presigned URLs, and `sandbox.credentials.sigv4` decides their fate. The object has three keys, `streaming`, `presigned` and `sigv4a`, and each accepts one of two values. With `"deny"`, the proxy fails the request. With `"passthrough"`, it forwards the request still signed with the masked placeholder, so the tool receives AWS's own rejection. Because the setting is unset by default, all three forms start as `"deny"`.

In user or managed settings, Tomás writes:

```json
{
  "sandbox": {
    "credentials": {
      "sigv4": {
        "presigned": "passthrough"
      }
    }
  }
}
```

The request is still rejected, now by AWS.